**Q: I'm new to Zoom webhooks and I'm using Express. What do I need to set up before I can check the signature on incoming events?**

You need to capture the raw request body. The distributed meeting fallback architecture reference in the partner-built Zoom plugin (anthropics/knowledge-work-plugins) marks this step as required for signature verification. In Express, pass a `verify` callback to the JSON parser and save the unparsed bytes as a UTF-8 string on the request:

```ts
app.use(express.json({
  verify: (req: any, _res, buf) => {
    req.rawBody = buf.toString('utf8');
  },
}));
```

The reference's webhook handler reads `req.rawBody` and computes an HMAC-SHA256 over the message `v0:${ts}:${rawBody}`, where `ts` comes from the `x-zm-request-timestamp` header. It compares the result with the `x-zm-signature` header and answers `401` when verification fails.